Three kinds of Claude API traffic became traceable on December 15 and 16, 2026. Requests to the OpenAI-compatible endpoint were recorded from December 15 as `anthropic.chat.completions.create` spans. Also from December 15, every request or notification going from the API to an MCP server got its own MCP client span. On December 16, the advisor tool's calls to its model followed, each as an `anthropic.model_request` span carrying the advisor's model and token usage. All three belonged to API tracing.